**Style guide: wording the reporting threshold in Claude Opus 4.8 review prompts**

A reporting threshold is the line that decides which bugs a code reviewer mentions and which it keeps quiet about. These rules apply to prompts for Claude Opus 4.8.

**Rule 1: Treat cautionary phrases as real instructions.** "Don't nitpick," "be conservative," and "only report high-severity issues" may be obeyed more faithfully by Claude Opus 4.8 than by earlier models. The model might find a bug and then omit it after deciding that it falls under your bar.

**Rule 2: Replace adjectives with consequences.** If one pass must both discover and filter issues, a qualitative term such as "important" is the wrong tool. Spell the threshold out concretely.

| Avoid | Prefer |
|---|---|
| Report important bugs. | report any bugs that could cause incorrect behavior, a test failure, or a misleading result; only omit nits like pure style or naming preferences. |

**Rule 3: When you want coverage, state the trade-off and ask for rankings.** The recommended coverage prompt includes these sentences:

```text
Your goal here is coverage: it is better to surface a finding that later gets filtered out than to silently drop a real bug. For each finding, include your confidence level and an estimated severity so a downstream filter can rank them.
```

**Rule 4: Measure each rewording.** Run revised prompts against a subset of your evals or test cases and iterate. That is how you confirm gains in recall (the fraction of real bugs reported) or in F1 score, which combines recall with precision.